**I run engineering at a listed company. Where does Quantium say a Claude Code rollout gets hard at our scale?**

At governance, according to Justin Spratt, Quantium's Executive, AI Partnerships. He told Anthropic that enterprise-scale Claude Code rollout gets hard for the same reason Claude Cowork does. A listed enterprise can't deploy Claude Code and let an engineer use it against production data without identity mapping and access controls in place. Smaller organizations have fewer constraints, which Spratt said is why pilots often happen there first. Quantium's own focus was on enterprise scale, where he said the change management challenge is greatest.